# Support inbox: four short replies about async tools

All four replies concern Claude Managed Agents (beta) sessions with async tools, where scripts make the agent's tool calls.

**"We got `tool_use_limit_reached_error`, but files are still changing."** That error marks the tool use limit, and on the primary thread new calls can still run after it. The same is true after `compaction_limit_reached_error`, after `billing_error`, and after any other `exhausted` error that is a stop, meaning a `session.error` whose `retry_status` has the type `exhausted`. Following a `billing_error`, the `auto` permission policy can deny a call because of the error. New calls fail, with no event, at the budget and after a refusal.

**"After that limit, a message killed our subagent's scripts, while the primary thread's scripts survived one."** A subagent's thread follows its own rule. After any stop but the budget, its next message ends scripts if it comes before the thread goes idle. Scripts that wait only on you stay open, and an error that comes as a thread starts to run again is excepted. The server also ends that thread's scripts that it paused for unread output.

**"The API rejected our message, and we're under budget."** Check the workspace. The API rejects a message while the workspace doesn't allow the session's inference geography.

**"Our Go client saw the same refusal on three idle events."** `StopDetails` (`stop_details` in the API, `stopDetails` in Java and PHP) can repeat on idle events until the next model request, so that can be a single refusal. A `requires_action` event reports it even without a category or explanation, whereas an `end_turn` event reports it only when the refusal supplied one.